**Reference card: Bundle Domain errors compared**

"Bundle Domain" is the name that Claude Tag API error messages give to a Bundle's domain entry, an entry that allows or blocks hosts. The errors below come from requests that change those entries. The API is a beta that only Claude Enterprise organizations can use, with the header `anthropic-beta: experimental-claude-tag-2026-10-21`.

| `error.details.error_code` | Status | Message |
|---|---|---|
| `domain_already_exists` | `409` | another Bundle Domain of the bundle has the same match and action |
| `domain_read_only` | `400` | the Bundle Domain is read-only |
| `domain_limit_exceeded` | `400` | the bundle holds as many Bundle Domains as it can |

**Status pattern.** Domain errors use `400`, and `domain_already_exists` is the only one that uses `409`. A handler that branches on status alone can't tell a read-only entry from a full Bundle, so it needs the code as well.

**A read-only entry.** `domain_read_only` answers an attempt to update or delete an entry that is read-only. The place to edit or remove such an entry is claude.ai. When the entry doesn't appear in claude.ai, your Anthropic account team is the party to ask.

**A full Bundle.** `domain_limit_exceeded` tells you that the Bundle is at its domain limit. There are two ways around it:

- Free a slot by deleting an entry, and then add the new one.
- Skip the new entry and put the host on an existing entry, provided that its action, ports, methods, and paths are the ones that you want.

The two errors can interact. If the entry that you would like to delete to free a slot is read-only, that deletion has to happen in claude.ai.